**Q: I've signed plenty of JWTs and always set issued-at to the current time, with an expiry hours away. Is that what's advised for Zoom Meeting SDK signatures too?**

No, the Zoom plugin's authentication reference, in Anthropic's knowledge-work-plugins repository, gives different advice for the JWT signatures that authenticate the Meeting SDK and the Video SDK. It recommends setting the expiry claim, `exp`, about 10 seconds after the signature is generated.

For the issued-at claim, `iat`, the recommendation is conditional: set it 2 hours in the past if `exp - iat >= 2 hours` is required. Backdating `iat` by 2 hours produces that gap between the two claims while `exp` still falls roughly 10 seconds after generation.